# The session's events as the client's memory

A Claude Managed Agents session produces events: the agent requests a custom tool (one that your code executes) with `agent.custom_tool_use`, a decision arrives as `user.tool_confirmation`, and the output goes back as `user.custom_tool_result`. Anthropic's reference custom tool loop for Python derives the state of every call from these events. Several of its behaviors follow from that choice.

**Recovery.** Since the state comes from the session's own events, the loop can reconnect after its stream drops, and a new process can pick up after the old one stopped.

**Decisions have no required author.** The first processed confirmation for a call settles it, whoever sent it. The word *processed* matters, as the loop's tracking function shows:

```python
if event.processed_at:
    seen.add(event.id)
elif event.type == "user.tool_confirmation":
    # This confirmation is only queued, and the server can still drop it.
    return
```

An approval given before a restart therefore still counts, another client can approve, and an allow ends a prompt that remains open. The same rule carries a risk: a script able to use an API key, a Claude API access token or a self-hosted worker's cloud credentials can approve its own call. Those credentials must stay beyond its reach.

**Interrupted work repeats.** A tool that was mid-run when the process died is executed again by the restarted loop. Custom tools must be written so that a repeat is safe.

**History decides whether there is work.** On start the loop reads the history and ends immediately if the last turn there is over. For that reason the `user.message` goes out before the loop begins. The simple synchronous streaming loop uses the opposite order and opens its stream before the message is sent.